The optional fields of an `mcp_toolset` number four: `default_config`, `configs`, `cache_control` and `tools`. The toolset configures a remote Model Context Protocol (MCP) server's tools in the Claude Messages API's beta MCP connector. `cache_control` is an object that sets up a prompt caching breakpoint for the toolset. `tools` is an array containing a pinned copy of the server's tool list, and it works only with the `mcp-client-2026-09-15` or `mcp-client-2026-11-21` beta header. The `mcp-client-2025-11-20` header does not support pinned tool lists.